Six months ago Luis grouped some of Claude's tool access under the label `marketing-stuff`. Now sales and product use it too, and when he sets up a new Slack channel he has to open it to remember that it holds HubSpot and Gong.

That group is a Claude Tag bundle, a named set of connectors, repositories, domain entries, plugins, and instructions. Its name is what an admin reads when deciding which bundles to add to a channel, so it works best when it describes what the bundle grants: `data-readonly`, `github-write`, `monitoring`, or `gtm-tools`. For Luis's bundle, `gtm-tools` would stay meaningful across all three teams. A team name such as `devprod-team` still has a use, when one team's full access is the unit that gets reused.